**Could someone show me an actual message that gets Claude to create a skill?**

One message is enough. This one asks Claude for a skill, meaning a reusable package of your approach, for a weekly team update:

```
Create a skill for my weekly team update. The format: three sections, wins, blockers, and priorities, each with at most three bullets. The tone: direct and factual, written for my manager to skim. Here's an example of an update that worked well: [paste one you were happy with].
```

Put your own details in place of the team-update ones, keeping the format, the tone and the example. Skills need Code execution and file creation turned on.